**Claude's built-in web search tool**

The web search tool is built into Claude and lets it search the internet while answering a user's question. It is meant for two kinds of information: current material, such as the latest developments in quantum computing, and specialized material on a narrow subject. In the Claude Academy course "Claude with Google Cloud's Vertex AI", the tool is identified by the type `web_search_20250305` and the name `web_search`. An application that enables it can pass along a question, and Claude looks up results on the web and answers from them.